A report generator that resends its instructions to the Claude API about every 20 minutes falls between two marks: slower than once per 5 minutes, faster than once per hour. A latency-critical app whose follow-up might arrive beyond the 5-minute point has a related need. So does a team seeking better use of its rate limit, given that cache hits are not deducted against it. All three cases point to the same prompt caching option, available at additional cost: the 1-hour cache, set with `"ttl": "1h"`.